A freelance ad maker sets every video segment to the maximum length out of habit and has noticed her credit balance dropping quickly. She asks whether trimming a few seconds makes any real difference.

The QuickDesign skill in anthropics/claude-plugins-community argues that tight duration picking on Seedance 2.0 saves real credit. Tight picking means choosing the shortest whole number of seconds that fits the segment's script instead of rounding up. The skill puts the cost at about 40 credits per second for 1080p reference-to-video, so unneeded seconds add directly to the bill.

It gives two comparisons. Choosing 11s instead of rounding to 15s saves 160 credits per segment, the gap between 440 and 600 credits. A 3-segment ad whose tight durations average 12s instead of 15s saves about 360 credits per video.